Three kinds of agents worked on Warp's open-source repo as of August 26, 2026: ones that write specs, ones that review, and ones that triage. None of the three relied on another's feedback cycle, since each had a self-improvement loop of its own, in which human feedback is turned into updates to skill files. The Claude Platform article published on that date, "How Warp builds self-improving agents on Claude," describes this as Warp running its skill-based mechanism at scale.